A product manager at a real estate firm is planning virtual open houses. One designer wants the video call to fill the whole browser tab and look like the app buyers already know. Another wants it in a panel beside the floor plan. The manager asks whether both are possible.

With the Zoom Meeting SDK for Web, they are. The `zoom-meeting-sdk-web` skill in the partner-built Zoom plugin for Claude describes two integration options. Client View is full-page and gives the familiar Zoom UI, which is what the first designer has in mind. Component View is embeddable and has a Promise-based API, so the meeting can sit in one area of the page, as the second designer wants. For a custom meeting UI, the skill says to prefer Component View first.